Events that behave unpredictably in a Zoom Meeting SDK integration on iOS point to the event listeners. Attaching them more than once is one possible cause, and detaching them too early is the other. The exact entry is "Random event behavior -> listeners attached multiple times or detached too early", and it is found in the fast decision tree of the Meeting SDK iOS 5-Minute Preflight Runbook in the partner-built Zoom plugin for Claude.